**Q: My app just needs to read Zoom Virtual Agent knowledge base articles, nothing else. Which scope should I be looking at?**

The match is `zva:read:km_kbs`. The classic OAuth scopes reference in the Zoom plugin for Claude, part of Anthropic's knowledge-work-plugins repository, lists it under the ZoomVirtualAgent category with the description "View your knowledge bases and articles". Three APIs are associated with the scope: Get article, Get articles and Get sync. All three are retrieval calls. Changes belong to a different scope in the same category, `zva:write:km_kbs`, which the reference maps to Create article, Update article, Delete article and Create sync request.